**Q: How does linking a customer's Claude organization kick off? Do I build the consent screen myself?**

Claude hosts the approval page, on `auth.claude.com`. For Linked billing, the Claude Platform OAuth (beta) feature where customers pay for Claude usage in your product through their own organization, the opening steps are:

1. Someone at the customer's company clicks the "Link your Claude organization" button in your product.
2. The browser passes that click to your back end.
3. Your back end responds by redirecting the browser to Claude's approval page on `auth.claude.com`.
4. The person signs in there and approves your app, which requires the Admin or Billing role in the customer's organization.

Your share of this opening stage is showing the button and issuing the redirect.